Someone has to be first against a cold prompt cache, and it does not need to be a user. An app can make that first call itself, at startup or on a timer, asking the Claude Messages API to process the prompt and store it at the `cache_control` breakpoint without answering. The reply comes straight back with `usage` filled in, `content: []` and `stop_reason: "max_tokens"`. This technique is pre-warming, requested with `max_tokens: 0`; it cannot be streamed or placed in a Message Batches request.